A travel planning app added a tool so that its Claude Fable 5 agent could show partial itineraries during long searches. The tool, `send_to_user`, displays a message verbatim without ending the turn. The definition is valid and the UI handler works, yet the message panel stays empty on almost every run.

Defining the tool is not sufficient. Claude Fable 5 rarely calls `send_to_user` unless the system prompt instructs it to. The developer pairs the tool with elicitation language, meaning text that tells the model when to make the call:

```text
Between tool calls, when you have content the user must read verbatim (a partial deliverable, a direct answer to their question), call the send_to_user tool with that content. Use send_to_user only for user-facing content, not for narration or reasoning.
```

A finished day of the itinerary counts as a partial deliverable under this instruction.